An internal reporting dashboard signs in with its identity provider's JWT and receives a token starting with `sk-ant-oat01-`. Sign-in clearly worked, yet the next Claude API request comes back with status 403. The developer starts rechecking the issuer address and signing keys.

Those settings are the wrong place to look, because the Workload Identity Federation exchange has already accepted the JWT. A 403 after a successful exchange means that the minted token's scope does not grant access to the endpoint being called.

The scope comes from the federation rule that matched, so the setting to check is that rule's `oauth_scope`. The response from `POST /v1/oauth/token` also includes a `scope` field holding the OAuth scope granted by the matched rule. The developer compares the rule's `oauth_scope` with the documented OAuth scopes to see whether it covers the dashboard's endpoint.